**The `description` field of `Implementation` (MCP 2026-07-28)**

`description` is an optional string field of `Implementation`, the interface that describes an implementation in the Model Context Protocol (MCP) schema, version 2026-07-28. It holds a human-readable description of what the implementation does. Clients and servers can both use it to provide context about their purpose and capabilities. For example, a server might describe the types of resources or tools it provides, while a client might describe its intended use case.